Inside a container used with `ant beta:worker poll --on-work`, a self-hosted Claude Managed Agents worker can serve its claimed work item without passing any arguments. The per-session secret is read from `ANTHROPIC_WORK_SECRET`. The work, environment and session IDs are read from `ANTHROPIC_WORK_ID`, `ANTHROPIC_ENVIRONMENT_ID` and `ANTHROPIC_SESSION_ID`. For the key, the worker's own `environment_key` is tried before `ANTHROPIC_ENVIRONMENT_KEY`. The SDK method with these fallbacks is `handle_item()` on `EnvironmentWorker`.